The Anthropic CLI is the command-line tool for Claude Platform, and it is invoked as `ant`. Its coverage of the Claude API is complete at the resource level: each resource that the API offers appears as a subcommand of `ant`. A developer who knows which API resource a job needs can expect to find a matching subcommand in the CLI.